When a trial's primary endpoint is the time until an event, the protocol presents Kaplan-Meier curves, a log-rank test, median time-to-event, a p-value and a hazard ratio with its 95% CI. Schoenfeld residuals are used to check that hazards are proportional. The model behind the hazard ratio is a Cox regression, which the clinical-trial-protocol skill in Anthropic's anthropics/life-sciences repository writes like this:

`h(t) = h0(t) × exp(Treatment + [Covariates])`